**Will any `pg_restore` do for a backup test?**

*My laptop has whatever PostgreSQL client tools came with it. Can I use them to test an encrypted self-hosted Claude Managed Agents backup against our Kubernetes database server?*

Only if `pg_restore` has the same major version as the database server. You also need the `age` encryption tool, version 1.4.0 or later, to decrypt the dump. A database administrator connected to the `postgres` database first creates the target:

```sql
CREATE DATABASE <database>_restored OWNER <role>;
```

Then load it, substituting your backup and backup key paths:

```bash
age -d -i cma-backup.agekey cma_server-<old-version>.dump.age \
  | PGSSLMODE=require pg_restore -d '<connection-string-for-restored-database>' --no-owner --exit-on-error
```

The connection string must name `<database>_restored`. Don't start a server on that database, and delete it afterward.